**New to Claude. If it swaps models on me, will I know? And does it go back to my original model on the next message?**

You'll know, and it won't switch back by itself. On Claude Sonnet 5.6 and Sonnet 5.5, a request flagged by certain safety checks falls back: Claude re-runs it on another Sonnet model within the same conversation. When the switch happens in your main conversation, a notice appears and the response carries a label naming the model that answered.

The model picker then stays on the fallback model for the rest of that chat until you change it yourself. This automatic switching is on by default in the Claude apps and Claude Code; on the Claude API, customers must opt into and configure fallbacks.